**Q: A colleague says we "already have async tools" because our Python code awaits everything through `AsyncAnthropic`. I'm not convinced. Who's right?**

You are. On the Claude Messages API, "async tools" describes the conversation: your application answers a slow tool call at once with a `tool_result` whose `status` is `"running"`, and it sends the tool's result later in another `tool_result` for the same call. The feature is unrelated to async functions in your code, including the Python SDK's `AsyncAnthropic` and `@beta_async_tool`.

To settle it, inspect a request body. An application that uses the feature declares `{ "type": "wait_20261101", "name": "wait" }` in `tools` and has running results in `messages`. Awaiting the client produces neither.